**Where to put the labels in your app's code**

If you want to label the parts of a prompt that your app sends to Claude, write the labels right into the prompt, as ordinary characters in the string. This Python line wraps the text held in the variable `old_policy` between two such labels:

```python
prompt = f"<old_policy>\n{old_policy}\n</old_policy>"
```

Typing them in works because these labels, known as XML tags in Claude Platform prompting, are nothing more than plain text in angle brackets.